While testing signup for an event-ticketing platform, a developer logs a single registration call for a new venue and later finds two records at Anthropic. She wonders which one is real.

The records are Claude API user profiles, each representing an end customer under a `uprof_` ID. The SDK can retry a request that times out, so one create call can leave two user profiles behind. The one to use is the one whose ID the response returns:

```python
client = anthropic.Anthropic()

profile = client.user_profiles.create(
    external_user_details={"reference_id": "venue-204", "country": "US"},
)

print(profile.id)
```

With the Python SDK, she stores `profile.id` on the venue's customer record and sends only that value on later requests. The other user profile is harmless, and she can delete it. Service instances should read the stored ID rather than each creating their own.